Money and human energy can go to growing a brand instead of policing it once routine brand management is automated. That is the argument of Chelsey Susin Kantor, quoted in an Anthropic customer case study just after it reports that enterprise clients cut brand compliance costs from $5M annually to a fraction. Kantor co-founded brand.ai, the company whose Claude-powered platform handles those routine tasks.